It is the busiest week of the year at a flower-delivery service, and the vetting server for staff prompts is only half built. The developer would like the Owner to switch on the organization-level permission now, but fears that unfinished rules would start blocking colleagues in Claude.

The switch is safe to flip. In a Claude Enterprise organization, **Allow for your organization** unlocks the settings page for Inference hooks, which hold prompts and tool calls for a verdict from the organization's AI security server. Turning it on always forces **Enforce verdicts** off, so nothing is inspected yet. That reset applies even to a configuration that had enforcement on earlier: it remains uninspected until someone turns **Enforce verdicts** on again. Before an endpoint has been saved, **Enforce verdicts** also stays off and carries a **Requires endpoint** badge.